`data-consolidate`, the dataset-building skill in Anthropic's Claude for Manufacturing plugin, takes five inputs from the ERP by connector: the item/part master, sales orders, production work orders, purchase orders and suppliers, and inventory positions. The ERP is either NetSuite or Infor M3. For M3, the file `shared/erp-connectors.md` says which call fills each input and what M3 does not give, and the skill tells Claude to read that file before an M3 pull.